**Required versus optional: missing values**

Required fields and optional fields differ in how a missing value reaches a leaf, the entry that represents one event in the Access Transparency transparency log (beta, Claude Compliance API).

| Served on the Activity Feed | Required field | Optional field |
| --- | --- | --- |
| Key omitted | `null` | no key |
| `null` | `null` | no key |

A leaf therefore never holds `null` for an optional field such as `user_profile_id`. An empty string counts as a value of its own and must not be converted to `null`.